**What belongs in a standing note to Claude**

A psychology lecturer keeps correcting the same things in Claude's drafts: the tone is too chatty and the references are formatted the wrong way. She wants to know where such standing preferences can live and what kinds are worth writing down.

Claude for Word, the Word add-in on Pro, Max, Team, and Enterprise plans, has an Instructions field under Settings in the add-in sidebar, and its contents apply to every conversation in Word. Three kinds of content suit it:

- Tone and style conventions, such as "use formal tone" or "follow APA citation style"
- Document structure preferences
- Recurring context about the user's workflow

The lecturer's two complaints fall under the first kind, so she enters both example phrases. These Instructions apply only to Word, not to Excel or PowerPoint.